An airline's crew-scheduling helper is moving from the Claude API to Claude Models on Google Cloud (Google managed). Its retry code assumes that the token from a refusal must be used in the same workspace, and the team wonders what replaces that rule.

The token belongs to fallback credit (beta, `fallback-credit-2026-07-01`), which credits a retry on a fallback model for the first model's cache reads. Claude Models on Google Cloud (Google managed) and Amazon Bedrock, including bedrock-runtime, have no workspaces, so the token is bound to the caller identity. Send the retry with the same credentials as the refused request. On these platforms, the wrong-organization error ends with `this account`.

The beta is also available on the Claude API, Claude Platform on AWS, Claude Models on Google Cloud (Anthropic managed) and Microsoft Foundry. A token from another platform returns `fallback_credit_token: was issued on a different platform`.